**Q: I installed the employment-legal plugin from claude-for-legal and want help hiring abroad. Do I just call the international-expansion skill myself?**

No, users don't invoke it directly. The international-expansion skill in Anthropic's employment-legal plugin is reference material, a planning framework for international hiring, and its frontmatter marks it as not user-invocable:

```yaml
name: international-expansion
user-invocable: false
```

Two commands load the skill: /expansion-kickoff and /expansion-update. Its own description says so: "Loaded by /expansion-kickoff and /expansion-update; not invoked directly." To get its planning framework, you run one of those two commands, which brings the skill in.